An orchestra's librarian wants to send scanned scores to an agent, and the developer has just applied new server values naming a bucket. Which command shows whether the servers on Kubernetes accepted it? Self-hosted Claude Managed Agents servers test the file store of the Files API (in preview) at startup, and this command, run after the values change is applied, prints the result:

```bash
kubectl -n cma-server logs -l anthropic.com/role=server --tail=-1 | grep 'file store'
```

Success reads `the file store works: the server wrote, read and deleted an object`. Failure reads `the file store failed its check`, with the cause in that line's `error` field. A third outcome is possible: the command prints neither line. In that case the developer reads the server logs to confirm that the server started at all.